Session transcripts from the Claude Enterprise Compliance API, local and remote alike, truncate tool data by default. Each tool input is limited to 10,000 bytes, and so is each text entry in a tool result; up to about 1 MiB is available on request. File contents are included through the tool calls in the transcript, as text only. The two families differ on non-text content: a local session transcript shows a placeholder for it, while a remote session transcript leaves it out.